Markifact's Google Ads MCP (Model Context Protocol integration) is what does the work in the Google Ads by Markifact plugin for Claude. According to Markifact's listing in the Claude marketplace, it builds Search campaigns, Performance Max campaigns and responsive search ads. The listing also says it manages budgets, bids, keywords and negatives, and that it runs reports and audits. Markifact states that every change waits for the user's approval.